Building a new Zoom whiteboard from an import and then checking how that import is going calls for one write scope and one read scope. The creation step uses `whiteboard:write:import` or `whiteboard:write:import:admin`, and the status check uses `whiteboard:read:import` or `whiteboard:read:import:admin`. These are granular OAuth scopes, permission strings matched to individual Zoom API endpoints, as tabulated in granular-scopes.md in the oauth skill of the partner-built Zoom plugin in Anthropic's knowledge-work-plugins repository.